**How to set up the working directory for an eval hill-climb**

The `/claude-api hillclimb` workflow improves a Claude-powered app by repeating rounds of change and rerun against a fixed eval. Those rounds may span several sessions, so the loop's state lives on disk, where it survives an interruption and leaves a history that the owner can inspect.

1. **Check for an existing layout.** If a prior eval already has a results directory and file layout, keep it. The requirement is that every run yields per-case data: the full transcript, `model`, `usage` and the grade dict, all taken from the same model call.
2. **Otherwise, create a directory.** `.claude/hillclimb/<flow-name>/` is the default location, and another path is fine if it suits the repo better.
3. **Use the default names exactly.** The report generator reads this tree directly, which makes file names and field names a contract.

```
.claude/hillclimb/<flow>/
  _state.json
  metrics.md
  narrative.md
  trajectory/
    scores.tsv
  baseline/
  v1/
  v2/
```

Three files sit at the top level. `_state.json` combines loop state with report configuration. `metrics.md` is a free-text markdown rubric explaining what each metric means, and the full viewer renders it. `narrative.md` is a running executive summary written by the model and rewritten after every round.

The file `trajectory/scores.tsv` is derived output. The report builder, in either its full or lite form, produces it with each case's mean on the primary metric and one column per round.